**Q: I'm brand new to all this. My team is about to let support agents view customers' browsers through Zoom. Is there a short list of things we should get right?**

There is a list of five in the customer support co-browsing guide that ships with the partner-built Zoom plugin (GitHub repository anthropics/knowledge-work-plugins). It applies to deployments of the Zoom Cobrowse SDK, which lets agents view and assist a customer's browser in real time. The five best practices are:

1. Clear privacy disclosure, so the customer knows what the agent can see.
2. Selective masking, which means hiding fields from the agent by default.
3. Session logging, covering both sessions and agent actions.
4. Agent training, on privacy controls and annotation.
5. Customer consent, obtained explicitly before a session starts.